**`web_search_20250305`, `web_search_20260209`, `web_search_20260318`: what's the difference?**

Those strings are the three versions of the Claude API's web search tool, and you choose one through the tool's `type` field.

* `web_search_20250305` is basic web search.
* `web_search_20260209` adds dynamic filtering, in which Claude writes and runs code that filters search results before they enter the context window. Claude 4.6 and later models and Claude Mythos Preview support it.
* `web_search_20260318` adds response inclusion control, meant for agentic workflows. Dynamic filtering applies to this version as well.

For example, this entry selects the newest of the three:

```python
tools=[{"type": "web_search_20260318", "name": "web_search"}]
```